About $500 per 10,000 tasks bought the same 10/10 pass rate as about $1,500 per 10,000 in the ten-claim insurance eval of the Claude Cookbook cost optimization guide, dated August 9, 2026. The higher figure (around $0.15 per task) belonged to the Opus high-effort baseline. The lower one (around $0.05 per task) was the least that any configuration in the Claude API model-and-effort sweep spent while still passing every claim in both trials, and it belonged to Sonnet at medium effort.